**Test users** is a per-app list with room for up to 10 people. It belongs to a single Linked billing app in the Claude Platform OAuth beta and names who can link an organization before that app is live. An entry has to equal the address of the person's Claude account exactly, with letter case as the only thing ignored. For that reason, `name+test@example.com` and `name@example.com` count as two different addresses.